**We use Claude Models on Google Cloud (Anthropic managed). Is there a separate procedure for hooking up our own Cloud KMS key?**

No. For a customer-managed encryption key (CMEK), Claude Models on Google Cloud (Anthropic managed) follows the Claude Platform steps for adding and attaching a Google Cloud KMS key. In the Claude Console, go to **Encryption keys** on the Data retention page, click **Add key**, paste the key's full resource name, click **Verify**, and then attach the key to a workspace. Attaching is permanent, since the key can't be removed or replaced afterward, and deleting the key leaves its data unrecoverable.

Two things differ. You need the `roles/claude.admin` IAM role instead of Organization Admin, and you open the Claude Console from Google Cloud.